**Q: We removed the allowed-domains constraint for the first EFS Terraform apply and restored it afterward. Are we done with that for good?**

Only until a later apply adds or replaces a grant. What you did is called forcing account access: take `constraints/iam.allowedPolicyMemberDomains` off the Google Cloud project, apply the setup file, and put the constraint back. It's a valid option for Enterprise Frontier Safeguards (EFS, in beta) customer-owned storage, but each such apply needs the same remove-and-restore cycle.

The other option has two steps, both on the bucket's project. Enforce `constraints/iam.managed.allowedPolicyMembers` with your own organization and the required accounts (Anthropic's seven and the project's Cloud Storage service agent), then override `constraints/iam.allowedPolicyMemberDomains`. Policy changes need up to 15 minutes to take effect.